A developer experimenting with coding agents is writing a long specification and worries that screens will get built before the data layer exists. The Canopy build plan, in Anthropic's archived riv2025-long-horizon-coding-agent-demo repository, guards against this with an explicit order of 49 numbered steps and a warning: "Follow these phases IN ORDER. Do NOT skip to frontend UI before Phase 1 and 2 are done." Phase 0 is Monorepo Setup. Phase 1 is the Shared Contract. Phase 2a is Infrastructure, which can overlap with Phase 2b, the Backend. Phase 3 is the Frontend, and Phase 4 is Integration + Polish. Frontend work starts only at step 24, after the API contract, the cloud stack and the backend handlers have been verified and committed.